**`claude_code_default_worker_environment_id`**

`claude_code_default_worker_environment_id` is a String setting in the Claude Compliance API response of `GET /v1/compliance/organizations/{organization_id}/settings`. Its value is the ID of the default environment for Claude Code cloud sessions, which admins choose under "Default environment". Like other String settings in that response, it is null when no value is configured.

```json
{"type": "string", "name": "claude_code_default_worker_environment_id", "value": null}
```